ID prefixes make a Workload Identity Federation rule for the Claude API easy to read: `fdis_` marks the federation issuer, `svac_` the Anthropic service account and `wrkspc_` the workspace. A rule for a Google Cloud workload places them in `issuer_id`, `target.service_account_id` and `workspace_id`. The excerpt below, which omits `match`, adds a `workspace:developer` scope and a 600-second token lifetime; it comes from the example rule `gcp-inference-worker`.

```json
{
  "name": "gcp-inference-worker",
  "issuer_id": "fdis_...",
  "target": {
    "type": "service_account",
    "service_account_id": "svac_..."
  },
  "workspace_id": "wrkspc_...",
  "oauth_scope": "workspace:developer",
  "token_lifetime_seconds": 600
}
```